A maintenance supervisor wants Claude to see her team's repair history and, ideally, close tickets once a machine is running again. Her plant uses Limble. According to the custom-connector skill in the Claude for Manufacturing plugin, Limble already publishes a hosted MCP, which makes it Tier 1, the top rung of the skill's access ladder, with nothing to build. It is not one of the plugin's four supported connectors, so it is added for the individual plant. The connection gives assets, work orders and maintenance history in real time. There is one limit: write scope for closing out work orders isn't confirmed publicly. The skill therefore has her plan on the plugin's `breakdown-diagnosis` skill drafting an update that the technician applies, rather than updating the ticket itself.